**Worked example: building the vault archive request for Google Cloud (Anthropic managed)**

A developer who reaches Claude through Google Cloud (Anthropic managed) wants to archive a vault. Vaults hold credentials for agents to use in sessions, and the operation that archives one is the beta Archive a Vault endpoint, `POST /v1/vaults/{vault_id}/archive`.

The work starts with the path. `vault_id` is the endpoint's one path parameter: a string that uniquely identifies the vault to archive. With the identifier stored in `VAULT_ID`, the path becomes `/v1/vaults/$VAULT_ID/archive`.

Next comes the prefix. On Google Cloud, the path is appended to a URL on `claude.googleapis.com` that names the project, the location `global` and the workspace, and that ends in `/invoke`:

```
https://claude.googleapis.com/v1/projects/$ANTHROPIC_GOOGLE_CLOUD_PROJECT/locations/global/workspaces/$ANTHROPIC_GOOGLE_CLOUD_WORKSPACE_ID/invoke
```

The full URL contains `v1` twice, once directly after the host and once after `invoke`.

For authentication, the developer runs `gcloud auth application-default print-access-token` and sends its output as a bearer token in the `Authorization` header. Following Anthropic's example for this platform, the request also carries `Content-Length: 0`, the version header `anthropic-version: 2026-10-21` and the beta header `anthropic-beta: managed-agents-2026-04-01`.

Assembled, the curl command reads:

```bash
curl https://claude.googleapis.com/v1/projects/$ANTHROPIC_GOOGLE_CLOUD_PROJECT/locations/global/workspaces/$ANTHROPIC_GOOGLE_CLOUD_WORKSPACE_ID/invoke/v1/vaults/$VAULT_ID/archive \
    -X POST \
    -H 'Content-Length: 0' \
    -H 'anthropic-version: 2026-10-21' \
    -H 'anthropic-beta: managed-agents-2026-04-01' \
    -H "Authorization: Bearer $(gcloud auth application-default print-access-token)"
```

Three shell variables need values before it runs: `ANTHROPIC_GOOGLE_CLOUD_PROJECT`, `ANTHROPIC_GOOGLE_CLOUD_WORKSPACE_ID` and `VAULT_ID`.